Storyboard drafts written by an animation studio's agents live on disk in each session's working folder. The studio has restored its database and wants to know what could vanish when sandboxes come back.

On a self-hosted Claude Managed Agents server, `/workspace` is at risk in two ways, each with its own precaution before sandboxes start.

First, sessions that were just archived again and sessions newer than the backup lose their files after sandboxes start. Copy their `/workspace` files beforehand.

Second, idle sessions can lose `/workspace` at the start. Note your usual retention value, then set it to `0` in the files of the release that you're starting, even if they lack the line. On Docker Compose, that's `.env`:

```
CMA_SANDBOX_WORKSPACE_KEEP=0
```

On Kubernetes, set `dispatcher.retentionDays` to `0` in each sandbox values file.